The developer of a travel-booking assistant notices cost spikes on particular turns: one where the app asks the model to reason more carefully, and one where it hands the model a new search function. Those turns match a known behavior of prompt caching on the Claude API. Changing effort (how much work the model puts into a reply) at the top level of the request, or adding a tool, in the middle of a cached session forces tokens that were already cached to be written again.

Anthropic measured the size of this with a triage agent on Claude Sonnet 5 and the 5-minute cache. The mid-session effort change rewrote 39,000 cached tokens, and the added tool rewrote 60,000. Together the re-writes cost $0.23 USD per session. Applying both changes together on the first request after a compaction cost less in the same test.